**Is a Haiku model OK as the advisor when my main model is Claude Opus 5.6? I was hoping to pair it with something small.**

The API rejects that pairing. With Claude Opus 5.6, the advisor tool (beta) needs a supported advisor, and three groups are ruled out: Haiku models, Sonnet models, and Opus models before Claude Opus 5. An unsupported advisor can produce a 400 error. There's a second thing to plan for if you're migrating from Claude Opus 4.8, 4.7 or 4.6, or from Claude Sonnet 5. Every supported advisor returns its advice encrypted, so any code of yours that reads the advice text has to be updated.